**Q: Can I hand `Raster` a nested array of colors directly in a Claude Code mod?**

No. `Raster`, the terminal's grid of colored character cells, takes `key`, `columns`, `rows` and `cells`, and `cells` is a packed string. You build it with a helper in your mod's own code. This `cellsOf` function packs rows of `[character, color]` pairs:

```javascript
const DEFAULT_COLOR = 0x01000000
function cellsOf(rows) {
  const numbers = rows.flat().flatMap(([char, color]) => [char.codePointAt(0), color, DEFAULT_COLOR])
  return new Uint8Array(Uint32Array.from(numbers).buffer).toBase64()
}

Raster({
  key: 'grid',
  columns: 3,
  rows: 2,
  cells: cellsOf([
    [['█', 0x2e7d32], ['█', 0xf9a825], ['█', 0xc62828]],
    [['█', 0x2e7d32], ['█', 0x2e7d32], ['█', 0xf9a825]],
  ]),
})
```

That draws two rows of three colored blocks. `cellsOf` is not one of the elements returned by `$.ui.resolve(e)`, so define it in your module before you call it.